**Q: A while back we swapped `~/.local/bin/claude` for our own launcher script. Now we're adopting `CLAUDE_CODE_PROCESS_WRAPPER`. Can the old swap just stay in place as a backup?**

No. Restore the original symlink in the same change that sets up the variable. Leaving it replaced causes two problems in Claude Code.

First, the first wrapped session starts the background service through both launchers at once. Second, the installation enters an externally managed state: `/doctor` reports it, auto-update leaves the file in place, and cleanup of old versions stays disabled until the installer manages that path again.

If the swap was there to cover sessions people start in a terminal, put a script named `claude` in a directory earlier on `PATH` instead, and have it run your launcher with the real binary.